Adeel Khan, founder of the Claude-powered K-12 platform MagicSchool, made two claims about its growth and use in Anthropic's case study. He said, "We're the fastest growing technology platform for schools ever." He also noted that, outside of coding assistant tools, MagicSchool may be "the most used domain-specific AI tool in the world." On professions that have embraced AI, he suggested that the order probably goes programmers, engineers, and then educators.